Learners in a language app can request a deck of pronunciation clips, which takes minutes to generate. Some close the app mid-job. Others type "skip the audio, just quiz me." The developer asks whether both cancellations need an immediate API call.

They differ. The clip generator uses async tools on the Claude Messages API, where a call stays open after a `tool_result` with `status: "running"` and is ended early by a `failed` result.

For the learner who left, work on the conversation has stopped. Storing the `failed` result in `messages` is enough, and no request is needed. It takes effect the next time the conversation is sent.

For the learner who wants the quiz, the conversation continues, so the `failed` result goes in the next request.

In both cases the result only tells Claude that the call ended, and the app's own code stops the generator.